Voice mode conversations in the Claude apps count toward the user's regular usage limits. Those limits are based on the subscription plan, whether it is Free, Pro, Max, Team, or Enterprise. Voice mode is the beta feature for speaking to Claude and listening to its responses, on Claude Mobile (iOS and Android), Claude Desktop, and the web.